**Which credential goes in the server's environment?**

A gardening app is adding plant-care answers written by Claude. The backend developer finds two kinds of key mentioned for the company's Claude Console organization, the organization used for building with the Claude API, and must choose one for the server. The same server code will run for both the mobile team and the web team, each with its own workspace.

The server calls Claude, so it needs a **Developer API key**. A workspace is a division of the organization, such as one per team or environment, and a Developer API key calls Claude in one workspace or in several. He can therefore use a key for each team's workspace or a key that works in both.

The other kind, a Console Admin API key, has a different job: it manages the whole organization, and only admins create it.